Puzzle levels for a mobile game are generated by Claude and then fed to a solver that confirms each one can be beaten. The studio runs every request at full strength just in case, though most levels are easy to produce.

Because the outcome is checkable, a cheaper policy fits: re-running failures at higher effort. Effort is the Claude API parameter governing how much thinking, tool calling, and self-verification the model does. Every level is generated at a low setting first, and only those the solver rejects run again at a higher one.

Two conditions apply. The failure signal must be sound: if the solver approves a dull or broken level, that failure slips through. And each first-pass failure takes two runs' worth of wall-clock time, so the saving costs latency on those levels.